Prefill means supplying the beginning of Claude's response yourself. On January 15, 2025, the Claude API added the ability to prefill Claude's response when using tools. That release allowed a prefilled response and tool use to be combined in the same request to the API.